Gintaras Goh locked Claude Code down to the company marketplace and assumed nothing else could load. During a spot check, a contractor started Claude Code pointed at a plugin folder on his laptop, and it loaded without complaint.

The contractor had run `claude --plugin-dir ./x`, which loads a plugin from a local directory for that session. The marketplace allowlist, `strictKnownMarketplaces`, has no say over that flag. The managed setting that does is `disableSideloadFlags`:

```json
{
  "disableSideloadFlags": true
}
```

Once Gintaras adds this to the organization's managed settings, the same `claude --plugin-dir ./x` command exits with a message that names `disableSideloadFlags`. The allowlist continues to control which marketplaces can be added, and the two settings are needed together to close both paths.